**We're adding the `us` endpoint. Data sharing for Claude Opus 5.6 is already on for `global`, so it's project-wide, yes?**

No, it's configured per location. On Claude Models on Google Cloud (Google managed), each location you use needs its own `setPublisherModelConfig` request for `claude-opus-5-6`, so send another one for `us`. Include both fields:

- `publisherModelConfig.dataSharingEnabledProvider` set to `ANTHROPIC`
- `updateMask` set to `dataSharingEnabledProvider`

Leaving out `updateMask` has a side effect: the request replaces your other settings for the model, such as logging. Remember too that data sharing gives Anthropic access to your prompts to Claude Opus 5.6 and its responses.